**Q: What Vertex AI settings did Claude Desktop's managed config have from the start? I need project, region and credentials.**

Seven Vertex AI keys were in the baseline configuration listed under Claude Desktop v1.3036.0 (2026-04-16). All are string-typed MDM keys for plist or registry deployment. `inferenceVertexProjectId` takes the GCP project ID and `inferenceVertexRegion` takes the GCP region. `inferenceVertexCredentialsFile` holds the path to a GCP credentials file. Three keys cover OAuth: `inferenceVertexOAuthClientId`, `inferenceVertexOAuthClientSecret` and `inferenceVertexOAuthScopes`, and the scopes key is a string like the others. `inferenceVertexBaseUrl` sets the Vertex AI base URL. The `inferenceVertexWorkforce` keys for Workforce Identity were not in the baseline; v1.10628.0 added them on 2026-06-02.